"Lay the groundwork" opens the Claude Academy course AI Fluency for Scientists (beta). It advises scientists to do two things before giving an AI their work: develop a plan for how they will collaborate with it, and decide what data they feel comfortable sharing with it. Learners finish this part with an understanding of different approaches to collaborating with AI, plus rules for what they want to share.